**If I turn on Claude's progress updates, will users be reading its interleaved thinking?**

No, those are separate things that share a location. Interleaved thinking is Claude's reasoning between tool calls. Progress updates also fall between tool calls, but they're short notes written for the person watching the agent, covering what Claude found and what it does next. They aren't reasoning.

One response can hold interleaved thinking, progress updates, or both together. On the Messages API, setting `thinking.display` to `"updates"` (beta `thinking-display-updates-2026-08-18`, on select models such as Claude Opus 5.6) fills in the text of the updates and leaves the reasoning blocks empty, so users get the status line without the reasoning.